A community radio station's playlist scheduler on `claude-haiku-5-5` received three mid-chat system messages: "no repeats within two hours," a changed effort level, and a new jingle-lookup tool. After the long chat was condensed, the developer wants to know what remains in force.

Compaction on the Claude API (beta, header `compact-2026-09-04`) summarizes mid-conversation `role: "system"` entries in `messages` along with the other summarized turns. Their text instructions and per-message effort levels stop applying, so the no-repeats rule and the effort level have to be stated again. The tool change can carry over:

1. Send the `inline-tools-2026-09-15` beta header on the compaction request. The returned compaction block records the change in `tool_changes`.
2. Send that block back unmodified.
3. Include the same header on every request that contains the block.